**Q: Our enforcement posture changed. How do I update what the ip-legal plugin knows about us?**

The IP Counsel Plugin (`ip-legal`) in Anthropic's claude-for-legal repository gives you three ways to change your practice profile, the plain-English document that every skill reads before doing anything.

The first is to re-run setup, which is the cold-start interview:

```
/ip-legal:cold-start-interview
```

The second is to edit the profile file directly. It lives at `~/.claude/plugins/config/claude-for-legal/ip-legal/CLAUDE.md`, a path that survives plugin updates. The third is to tell one of the plugin's skills to record a new position.

If you edit by hand, use the file at that config path. The `CLAUDE.md` that ships with the plugin is a template and is replaced at every upgrade.